`ClaudeOrchestratorPollErrors` is a sample Prometheus alert, severity warning, that detects failing PollSpawnHints calls on a Claude Code self-hosted orchestrator. The orchestrator is the optional autoscaling process that starts runners as sessions queue, in self-hosted environments that are in public beta on Team and Enterprise plans. A pod's 5-minute error rate must stay above zero for 2 minutes. Tune the rule as needed.

```yaml
- alert: ClaudeOrchestratorPollErrors
  expr: sum by (pod) (rate(claude_code_self_hosted_orchestrator_poll_errors_total[5m])) > 0
  for: 2m
  labels: {severity: warning}
  annotations:
    summary: "Orchestrator {{ $labels.pod }}: PollSpawnHints failing ({{ $value | humanize }}/s over 5m)"
```